A comic-book marketplace has had its own encryption key active on its default workspace for a week. Monday's checklist has three items: register a new alert address with Anthropic, add a notification type to an older one, and renew another's secret. The lead wants to know what each step encrypts.

All three involve organization webhook endpoints, a beta Admin API feature on the Claude API, and each uses the customer-managed encryption key differently:

- `POST /v1/organizations/webhooks` creates an endpoint and encrypts its `name`, `description`, and signing secret.
- `POST /v1/organizations/webhooks/{webhook_endpoint_id}` updates an existing one. Any update encrypts `name` and `description`, even when it changes only `enabled_events`.
- `POST /v1/organizations/webhooks/{webhook_endpoint_id}/regenerate_signing_secret` replaces the secret and encrypts the signing secret.

After any of these, that endpoint depends on the key, so its deliveries fail while Anthropic can't use it.